**Whiteboarding a chat product on Claude Managed Agents. Which boxes do I draw, and what goes in each?**

Draw two. The first is a chat framework, which renders the chat surface and displays the events it receives. The second is a managed session, meaning a running agent instance, on the server side. That session runs the agent loop, holds the transcript, executes tools in a sandbox, and streams events toward the front end.

Claude Managed Agents is in beta, and its three chat quickstarts in the `anthropics/claude-quickstarts` GitHub repository all follow this division. They differ in the framework that fills the first box: Vercel's Chat SDK, assistant-ui, or CopilotKit with AG-UI. Each one is a complete, runnable application you can study before designing your own.